On a Claude Managed Agents (beta) event stream, you may see a thread that the platform spawns and that ends by itself: `session.thread_created`, `session.thread_status_running`, an `agent.thread_message_received` for the primary thread, `session.thread_status_idle` with `stop_reason: end_turn`, and finally `session.thread_status_terminated`. That sequence is typical of the agent consulting its advisor model, a feature absent on Amazon Bedrock. To identify it, check `agent_name` on the lifecycle events or `from_agent_name` on the received message. Both hold the reserved name `anthropic.advisor`.